The configure command in Anthropic's hookify plugin flips the state of every rule that the user selects. Claude determines the current state from the option label, so an enabled rule becomes disabled and a disabled rule becomes enabled. It then reads the rule file and changes the `enabled` field with the Edit tool, handling values both with and without quotes. The edit pattern for disabling a rule is:

```
old_string: "enabled: true"
new_string: "enabled: false"
```